Mei set up the list of sites that Claude Code's sandbox may reach, along with several `domain:` rules, typing the hostnames by hand. One package registry still seems unreachable, and she has reread the list three times without spotting the problem.

A typo in a hostname is easy to miss by eye. Claude Code 2.1.361, released January 6, 2027, added a check for mistyped hosts in sandbox site lists and in `domain:` rules. Two commands use it, with different roles. From the shell, this one lists the mistyped hosts:

```
claude doctor
```

Inside a Claude Code session, this one offers to fix them:

```
/doctor
```

Mei runs `claude doctor` to see which entries are flagged, then uses `/doctor` when she wants the correction offered to her.